**The `Fn` key and Claude Code's fullscreen scrolling**

`Fn` held together with an arrow key stands in for the navigation keys that some keyboards lack, MacBook keyboards among them. In Claude Code's fullscreen rendering, a research preview whose scroll shortcuts are built on `PgUp`, `PgDn`, `Home` and `End`, the mapping is:

- `Fn+↑` sends `PgUp`
- `Fn+↓` sends `PgDn`
- `Fn+←` sends `Home`
- `Fn+→` sends `End`

One combination is an exception: on macOS, `Ctrl+Fn+→` never reaches Claude Code, so it can't serve as `Ctrl+End`.